**GrowthX plugin: just a writing tool, yes?**

No. Writing and editing briefs and articles is one part of it, but the marketplace listing for the GrowthX plugin for Claude names four other uses beyond drafting and draft checks. According to that listing, the plugin is also used to keep the Context current, plan the strategy, analyze the site and read reports. "Context," capitalized, is the listing's term for something the plugin keeps up to date. Like the writing tasks, these four are carried out through the GrowthX connector. The listing, which describes the plugin as "GrowthX for Claude," is at claude.com/marketplace/plugins/growthx.